`get_granted_scopes`, `search_people`, `get_me` and `read_resource` are read-only tools in the Microsoft 365 connector for Claude with work or school accounts. `get_granted_scopes` lists the Microsoft Graph permissions the connector has for the signed-in user and requires no permission. `search_people` finds people by name or email address with `People.Read`. `get_me` reads the user's own profile with `User.Read`. `read_resource` reads files, SharePoint pages, emails, calendar events, Teams messages, or meeting transcripts by URI, and its permission depends on what it reads.